Opening sessions with a saved agent ID is the job that application code keeps in the recommended design for Claude Managed Agents (beta). In the Anthropic Java SDK that means passing the ID to `client.beta().sessions().create`, and this session traffic is called the data plane. Creating and updating agents and environments is assigned elsewhere, to Anthropic's `ant` CLI, which syncs version-controlled definition files with `ant apply`. That create and update work is known as the control plane.